**Troubleshooting: Claude WIF token exchange fails after a Kubernetes upgrade**

**Symptom.** Pods on a self-managed Kubernetes cluster had been reaching the Claude API through Workload Identity Federation (WIF), trading their projected service account tokens for Anthropic access tokens. After a cluster upgrade the exchanges fail with a signature error. The opaque `401` `authentication_error` response says only `Authentication failed`, and the authentication history page in the Claude Console shows the deny reason.

**Likely cause.** The federation issuer, the record of who signs the tokens, was registered with `inline` keys, and the cluster has rotated its service account signing key. Such rotations are uncommon and usually coincide with upgrades. Keeping inline keys current is your responsibility, and the failures continue until the new JWKS (JSON Web Key Set) is pushed.

**Fix.** Refetch the keys from inside the cluster:

```bash
kubectl get --raw /openid/v1/jwks
```

Update the issuer using the entries of the returned `keys` array. Do not paste the enclosing `{"keys": [...]}` object.

```json
{
  "name": "onprem-k8s",
  "issuer_url": "https://kubernetes.default.svc.cluster.local",
  "jwks": {
    "type": "inline",
    "keys": [{ "kty": "RSA", "kid": "...", "n": "...", "e": "AQAB" }]
  }
}
```

**Also confirm the registered issuer.** The correct issuer varies by environment. AWS EKS, Google Cloud GKE and Azure AKS use a provider-managed issuer URL. With SPIRE running, the issuer is the SPIRE OIDC Discovery Provider and not the cluster API server. For every other distribution or managed provider, the URL reported by the cluster is the one to use.